Someone who wants to make a presentation while working in Claude, revise it, send it to others and later find out who engaged with it has a marketplace plugin covering that whole sequence. The four steps of creating, editing, sharing and checking engagement are the stated purpose of Pitch, whose entry in the Claude marketplace is found at claude.com/marketplace/plugins/pitch.